**Q: I'm moving a resource out of beta in the Anthropic Terraform provider, and the plan shows an update. My configuration marks one of its values as sensitive, so I think that's expected. True?**

A: True. When you switch to the type without `beta_` using a `moved` block, the plan should have nothing to add, change, or destroy. The one exception is a resource with a value that the configuration marks as sensitive, which plans an update that changes nothing. Apply the move before any other change. Terraform doesn't carry `sensitive` marks across a change of type, so until the move is applied, a plan that changes or destroys the resource shows the old value.